The director of a river conservation group spent much of last spring writing proposals to foundations that turned out to have no interest in environmental work. This year she wants to spend less time guessing and to approach only organizations with a record of supporting efforts like hers.

Kindora Funder Discovery, a plugin on the Claude marketplace, addresses this problem. Its listing claims that it helps nonprofit leaders "discover aligned funders faster, with real data on who funds causes like yours." An aligned funder here is one that supports causes similar to the nonprofit's own. The data the listing points to consists of more than 168,000 searchable foundations and millions of grant records, which can be explored from Claude. The speed benefit is the listing's statement about the plugin. The director can add it through the "Add to Claude" button.